A newsroom's archive agent on Claude Managed Agents searched its content system through an MCP tool server without trouble, then lost access. The developer had stored only an access token in the vault, Anthropic's credential store, and that token expired.

This is expected for an `mcp_oauth` credential without a `refresh` block: it works until expiry, and then the agent loses access. Omitting `refresh` entirely is correct when you have only an access token with no refresh capability.

His provider does issue refresh tokens, so he includes the block under `auth`. It enables auto-refresh, and `token_endpoint` is where Anthropic posts the `refresh_token` grant:

```json
"refresh": {
  "refresh_token": "<refresh token>",
  "client_id": "<your OAuth client_id>",
  "token_endpoint": "https://auth.cms.example/oauth/token",
  "token_endpoint_auth": { "type": "none" }
}
```

The `none` type shown suits a public OAuth client with no secret. Anthropic then refreshes the token before it expires.